Claude Opus models fall into three price groups on the Batch API, Claude's asynchronous service. MTok means one million tokens.

- Opus 5.6 and Opus 5.5: $2 input, $10 output per MTok.
- Opus 5, 4.8, 4.7, 4.6 and 4.5: $2.50 input, $12.50 output per MTok.
- Opus 4.1 and Opus 4: $7.50 input, $37.50 output per MTok.

The last group is retired with exceptions. Opus 4.1 remains on Bedrock and on Claude Models on Google Cloud (Google managed), while Opus 4 remains only on Claude Models on Google Cloud (Google managed).